A skill in Claude is a saved set of instructions for one task. The Sales plugin supplies ready-made ones, and once the plugin has been added, they can be used in any chat. To use one, type `/` followed by the skill's name. For example, this starts the skill that prepares a pre-call brief:

```
/call-prep
```